Passengers on a ferry line get weather-delay notices drafted by an agent. When the Ruby notifier restarts mid-run, it first downloads what happened so far and then starts listening, and anything produced between those two steps is missed.

Reversing the order closes that gap. A Claude Managed Agents stream delivers only events that occur after it opens, so a reconnecting client opens it before anything else. New events buffer on the open stream while the history is fetched, and live tailing starts once the listing has finished. With the Anthropic Ruby SDK:

```ruby
require "set"

stream = client.beta.sessions.events.stream_events(session.id)

seen_event_ids = Set.new
client.beta.sessions.events.list(session.id).auto_paging_each { |past| seen_event_ids << past.id }

stream.each do |event|
  next if seen_event_ids.include?(event.id)
  seen_event_ids << event.id
  # handle the live event
end
```

The set of ids lets the loop skip events that already appeared in the history.